# Active element, normal element and share render compared

A Custom UI app built on the Zoom Meeting SDK for Windows displays meeting content in its own window. The Custom UI example in the partner-built Zoom plugin (anthropics/knowledge-work-plugins) uses three kinds of display object, and each is told what to show in a different way.

| Object | Displays | Call that supplies content |
|---|---|---|
| `IActiveVideoRenderElement` | The current speaker | `Start()` |
| `INormalVideoRenderElement` | One specific participant | `Subscribe(userId)` |
| `ICustomizedShareRender` | A shared screen | `SetShareSourceID(nShareSourceID)` |

For the active speaker element, the example says that `Show()` is not enough. Tracking of the speaker begins when `Start()` is called:

```cpp
pActive->SetPos(activeRect);
pActive->Show();
pActive->Start();  // Begin auto-tracking active speaker
```

A normal element is tied to a participant by user ID. Left without a `Subscribe(userId)` call, it shows nothing, according to the example.

Both element types live in a video container, the `ICustomizedVideoContainer`, and are placed with `SetPos()`. The rectangle passed to `SetPos()` is measured relative to that container, so screen coordinates and parent-window coordinates are the wrong reference.

The share render is driven by an event. Its listener implements `onSharingSourceNotification(unsigned int nShareSourceID)`, which branches on the ID. When `nShareSourceID > 0`, the callback makes three calls in turn: `SetShareSourceID(nShareSourceID)`, `SetViewMode(CSM_FULLFILL)` and `Show()`. In the remaining case it calls `Hide()`, which takes the shared screen out of view.